**Q: One step of my Claude API agent reads piles of search output just to produce a short answer. Would handing it to a subagent help, and does the subagent reuse my prompt cache?**

A self-contained, bulky step is a good fit. A subagent is a nested loop that absorbs its own heavy tool results and hands back one line, and it can optionally run on a cheaper model. The parent's context stays free of that search output. The cache is not reused: a subagent starts a fresh prefix with no prompt cache shared with the parent, so include that in your cost estimate. Skip the subagent when the model making the decision needs the intermediate context to judge well.